Whether payroll will clear depends on the cash in the account the day before it runs, which is why a sourced opening balance is required for this warning. Claude starts from that balance, adds inflows, subtracts outflows, and uses the low end of the confidence band. If payroll of USD 22,000 is due April 15 and low-band cash on April 14 is USD 19,200, the stated shortfall risk is USD 2,800. Anthropic's small-business plugin calls this the payroll crunch flag, one of the named risks in its cash-flow-snapshot skill.